**Q: Is a Slack channel ID alone enough to search for a channel in the Claude Tag API? I'm on C#.**

No, List Slack Channels requires the workspace ID. To find one channel, send the channel ID along with it. In C#, the two parameters are `SlackWorkspaceID` and `SlackChannelID`.

The spellings differ across SDKs:

- Query parameters: `slack_workspace_id` (required) and `slack_channel_id`
- C# and Go: `SlackWorkspaceID` and `SlackChannelID`
- Java: `slackWorkspaceId` and `slackChannelId`
- PHP: `slackWorkspaceID` and `slackChannelID`

Both values are Slack's own IDs. List Slack Workspaces uses just the first one, `slack_workspace_id`, as its filter. The Claude Tag API is in beta and available to Claude Enterprise organizations only.